**The instrument-data-to-allotrope workflow**

The `instrument-data-to-allotrope` skill in Anthropic's bio-research plugin follows four steps:

1. Detect the instrument type from the file contents, either by auto-detection or as specified by the user.
2. Parse the file with the allotropy library (native parsing) or with a flexible fallback parser.
3. Generate the outputs: Allotrope Simple Model (ASM) JSON, flattened CSV, and Python parser code for handoff to a data engineer.
4. Deliver the files together with a summary and usage instructions.